A customer support manager relies on three workflows in Claude: an escalation template a coworker sent him, the PowerPoint generation that comes built in, and a tone checker he installed from the company's library. He would like to offer all three to the entire company under his own name.

None of them qualifies. These workflows are skills, and the "Publish to org" action on Team and Enterprise plans works only for skills the user created. Claude excludes skills that were shared with the user, Anthropic's built-in skills, and skills installed from the organization's library. Each of his three falls into one of those categories.

Anthropic's built-in skills are already available to all users, and the escalation template would have to be published by the coworker who created it. A skill the manager creates himself can be published, provided an owner has turned on the organization's Publishing setting.